Expense approval with a human in the loop is the scenario that the Claude Managed Agents cookbooks, in the anthropics/claude-cookbooks repository, use to teach custom tools. A reader who wants to see how a custom-tool round trip works, how to handle the `requires_action` idle bounce, or how to dedupe parallel tool calls will find those subjects in an example built on the tools `decide()` and `escalate()`. The example lives in `CMA_gate_human_in_the_loop.ipynb`.